Turn-scoped system messages on Claude Platform have a limited period of effect: each one applies only until the next user message. They are a type of mid-conversation system message, meaning a system instruction added partway through a conversation. Once the next user message arrives, the turn-scoped message stays in the history, but it renders nothing and costs no input tokens.